An emoji, a team name and the dates covered in parentheses make up the header, and three lines labeled "Progress:", "Plans:" and "Problems:" come after it. The emoji is chosen to be fun and to reflect the vibe of both the team and its update.

```
[pick an emoji] [Team Name] (Dates Covered, usually a week)
Progress: [1-3 sentences of content]
Plans: [1-3 sentences of content]
Problems: [1-3 sentences of content]
```

No other formatting is permitted for a 3P update under `3p-updates.md`, the guide in Anthropic's internal-comms skill in the anthropics/skills repository.